You don't have to sit and watch Claude Code work through a long refactor. Start the task, walk away, and let a desktop notification tell you when it finishes. The mechanism is a hook, a shell command triggered by a Claude Code event, in this case a `Stop` hook. Asking Claude "add a Stop hook that sends a desktop notification when you finish" gets the script written and connected.